**First week with the Anthropic Python SDK. What does a full request look like when a remote tool should draw a graph for me?**

Use the MCP connector (beta), which calls tools on a remote Model Context Protocol (MCP) server from the Messages API. Define the server, point a toolset at it by name, and send the beta header that enables images:

```python
import anthropic

client = anthropic.Anthropic()

response = client.beta.messages.create(
    model="claude-opus-5-6",
    max_tokens=4096,
    messages=[{"role": "user", "content": "Chart our revenue by quarter."}],
    mcp_servers=[
        {
            "type": "url",
            "url": "https://example-server.modelcontextprotocol.io/sse",
            "name": "example-mcp",
            "authorization_token": "YOUR_TOKEN",
        }
    ],
    tools=[{"type": "mcp_toolset", "mcp_server_name": "example-mcp"}],
    betas=["mcp-client-2026-11-21"],
)

print(response)
```

Swap in the URL and token of a server that can draw charts. Pick one you trust, since its images reach Claude before your code can examine them and may contain text meant to steer Claude.